Incidents dropped 5% at Salesforce while the volume of pull requests was going up, with pull requests merged per developer rising 79% over a year. Anthropic cited the drop as a sign that quality improved together with productivity. The finding appears in "Re-engineering how a global enterprise builds itself," Anthropic's case study covering Salesforce's use of Claude Code in engineering.